Late on a Friday, Leila finally found the query that showed a payment worker failing. She wants the same failure caught automatically next time, but she worries that a hastily made alert will wake her teammates all weekend.

With the Bronto connector, Claude can turn the query that exposed a problem into a monitor. It creates two kinds, threshold monitors and no-data monitors, and either can carry an optional AI investigation prompt. Every monitor Claude creates starts muted, always, so nothing pages anyone until the user has reviewed it in Bronto. Leila can ask Claude to build a threshold monitor from her query, leave for the weekend knowing it is silent, and review it in Bronto on Monday.